Four checks come before a TypeScript program uses JSON returned by a Claude Agent SDK agent: the message is a result, its subtype is `success`, it is not flagged as an error, and it carries structured data. Written out, the condition is:

```typescript
message.type === "result" && message.subtype === "success" && !message.is_error && message.structured_output
```

The messages come from `query`, imported from `@anthropic-ai/claude-agent-sdk` and consumed with `for await`. What makes the agent return schema-shaped data after its tool calls is the `outputFormat` option, shown here with `todoSchema`, a JSON Schema object, and `prompt`, the task string:

```typescript
query({ prompt, options: { outputFormat: { type: "json_schema", schema: todoSchema } } })
```